The Bundle that belongs to an organization's on-call setup has to be changed in claude.ai. An attempt to edit it through the Claude Tag API is refused, including an edit that would leave every value as it is. The refusal is a `400` with the message "bundle_id: the on-call bundle is edited in claude.ai" and the error code `bundle_on_call`. The Claude Tag API is in beta and is restricted to Claude Enterprise organizations.